**Collecting 2,500 Claude Academy enrollments**

An organization with 2,500 Claude Academy enrollments can't fetch them in one Admin API response, because a page holds at most 1,000, and only 20 when no size is requested. The results of `GET /v1/organizations/academy/enrollments` are read page by page, keeping the filters and the order unchanged throughout. The size is chosen with `limit`. Each response supplies `next_page`, which the following request sends as `page`, until a response returns `next_page` as `null`.